A user profile is an API record that lets Anthropic distinguish one customer's or application's requests from your own requests and from those of your other customers. It matters when you offer Enterprise Frontier Safeguards (EFS) to customers, a beta capability, because a single workspace with EFS on can carry requests from many customers. For that reason, each request carries the ID of a user profile.